Ravi's inventory script grabs the first item of each model reply and expects it to be the function request. Sometimes that first item turns out to be the model's reasoning, and the script fails.

He is calling Claude Haiku 5.5 (`claude-haiku-5-5`) through the Claude API. This model may return a thinking block, a content block of type `thinking`, ahead of the `text` or `tool_use` block. That happened in the Claude Cookbook "Tool choice" notebook's sentiment examples with `tool_choice={"type": "auto"}`, the mode where Claude decides whether to call a tool: a `ThinkingBlock` came before a `TextBlock` in one response and before a `ToolUseBlock` in another.

Code should therefore read content blocks by type rather than by position. In the Anthropic Python SDK, Ravi loops over the content:

```python
for block in response.content:
    if block.type == "text":
        print(block.text)
    elif block.type == "tool_use":
        print(block.name, block.input)
```